Marta runs operations for a small architecture studio, and a colleague has asked her to approve an add-on for Claude. Before she agrees, she wants to know whether anyone has checked who made it.

The add-on is Document Skills, a plugin listed in the Claude plugin marketplace on claude.com. Its listing shows a field called developer tier, and the value there is "Verified". The listing explains the label this way: "Verified plugins come from developers whose identity Anthropic has verified."

The label therefore answers Marta's question about the maker. As worded, it is a statement about the developer's identity, and Anthropic is the party that did the verifying. To confirm it herself, she opens the listing at https://claude.com/marketplace/plugins/document-skills and reads the developer tier shown under the plugin's name.